**`manifestDeps` entries: `file` and `pattern`**

`manifestDeps` is a signal under `relevance.signals` in a Claude Code plugin's `marketplace.json` entry that matches dependencies declared in package manifests Claude has read during the session. Each entry is an object holding two JavaScript `RegExp` source strings. `file` is tested against the manifest's path without regard to case. `pattern` is tested against the contents of that file, and there case does matter.

```json
{ "file": "...", "pattern": "..." }
```